`processed_at` on a Claude Managed Agents event tells a reconnecting client whether a history entry is still queued. An event with no `processed_at` has not been processed yet, and the live stream sends it once processing happens. When merging history with the stream, skip such events and keep their IDs out of `seen`, the set used for deduplication. In Python:

```python
history = client.beta.sessions.events.list(session_id=session_id)
seen = set()
for ev in history:
    if not ev.processed_at:
        continue  # still queued
    seen.add(ev.id)
```